No special step triggers an advisor call that was left waiting behind one of your own tools. Consider an executor model on the Messages API that asks to read a file through a client tool and also asks the advisor model for a plan through the beta advisor tool. The application replies with the file's `tool_result` block and keeps the advisor tool in `tools`, and the advisor runs as that following request begins. The stop reason that marks this situation is `"tool_use"`.